A graduate student in marine biology has a survey report on his laptop and wants his script to send it to Anthropic's platform. He knows how to make HTTP requests but is unsure which method and address to use. The answer is the Upload File operation in the beta Files API of the Claude API, which is a `POST` request to `/v1/files`:

```
POST /v1/files
```

The path ends at `files` and carries no file ID, unlike the paths for downloading, deleting or reading the metadata of a file, which all contain `{file_id}`. The method is what makes this request an upload. The same path, `/v1/files`, also serves the List Files operation, which uses `GET`, so a script that sent `GET` by mistake would be asking for a list of files instead of uploading his report.